An operations engineer at a small asset manager has been asked to set up bond pricing, currency rates and option valuation for the firm's analysts. Before she starts, she wants to know how many separate data connections she will have to configure and maintain.

For the LSEG Financial Analytics Plugin, the answer is one. This partner-built plugin, found under `plugins/partner-built/lseg` in Anthropic's anthropics/financial-services GitHub repository, connects to the LFA MCP Server. That server provides financial analytics tools from LSEG, the London Stock Exchange Group, over MCP (the Model Context Protocol). Every tool the plugin uses, from `bond_price` to `option_value` and `qa_macroeconomic`, is served by this single server, so no additional connectors are needed. Her setup plan lists the LFA MCP Server and no separate connector for bonds, FX or options.